# Before you sign out of Claude for Outlook

Claude for Outlook, the Outlook add-in in Claude for M365, treats a sign-out differently from the other Office apps. Go through these points first.

1. **Expect Outlook data to be deleted.** A sign-out or an account switch deletes Claude for Outlook data. In Excel, PowerPoint, and Word, signing out and back in brings up the same conversations because your identity stays the same, but Outlook conversations in the same storage are gone.

2. **Check whether the sign-out is part of a move to the Enterprise Admin Console.** When a third-party platform deployment moves there, the member steps ask you to sign out first, and that removes all Outlook conversations in the same storage. After you connect, remaining conversations made through the same connection move to your Claude account the next time the add-in loads. Any tied to a Microsoft account wait for Office to confirm that account, and those from other connections stay on disk unlisted.

3. **Know what else is cleared.** Signing out removes the sensitivity label list from local storage. That list is also removed when the add-in next reads it once it is 7 days old. Local data with no retention rule of its own stays until you delete it or the browser profile is wiped.

4. **Confirm you have an identity for style learning afterwards.** The writing style guide needs a Claude account sign-in or a Microsoft Entra ID identity that Office can read, and it has no per-installation fallback. With neither, Claude for Outlook does not learn from sent mail, omits the "Learn my writing style" button, and sends no guide built by an earlier version. What you type in the Writing style field still applies.